Arjun juggles many Claude Code sessions and renames each one by hand after the bug it concerns. He also finds it cluttered when a rejected message, often a long paste, is echoed back to him in full.

His `UserPromptSubmit` hook, which runs before Claude processes a prompt, can handle both through JSON output. `sessionTitle` sets the session title, so the hook can name sessions automatically from the prompt's content. `additionalContext` adds a string to Claude's context alongside the prompt.

```json
{
  "hookSpecificOutput": {
    "hookEventName": "UserPromptSubmit",
    "sessionTitle": "BUG-412 login timeout",
    "additionalContext": "Related bug: BUG-412"
  }
}
```

When the hook blocks a prompt, `"suppressOriginalPrompt": true` inside `hookSpecificOutput` keeps the prompt text out of the block message. The prompt can still appear in local files such as the session transcript and prompt history.